The fastest way to see whether a newly written playbook "is capturing the right cuts", according to the cold-start-interview skill of Anthropic's privacy-legal plugin (claude-for-legal), is to triage one real processing activity. Triage decides whether the activity calls for a privacy impact assessment (PIA), requires a mandatory GDPR data protection impact assessment (DPIA), or can proceed, and it brings up any conflicts with the privacy policy. For that reason the skill suggests this as a team's first task, using the command below.

```
/privacy-legal:use-case-triage
```